**Some of our Claude groups were made by hand and others come from our identity provider. Can I tell them apart through the API, and see which roles each one carries?**

Both answers are on the Compliance API group record returned by `GET /v1/compliance/groups`. The `source_type` field is `direct` for a group created manually through claude.ai. It is `scim` for a group synced from an external identity provider through SCIM (System for Cross-domain Identity Management). The `roles` array holds the IDs of the roles assigned to the group. Here are those fields from one record:

```json
{
  "id": "rbac_group_01P9qRsTuVwXyZa2BcDeFgHjK",
  "source_type": "scim",
  "roles": ["rbac_role_01N2pQrS8tUvWxYz5AbCdEfGh"]
}
```

The role IDs match those from List Compliance Roles, so you can join on them to get each role's name and description.